**Q: My Claude Code plugin's MCP server needs an API token from each user. What should I tell them in the docs?**

Put the token requirements in the plugin's README. The authentication reference in the plugin-dev toolkit's mcp-integration skill says to always document them there, and its template has three parts. The first lists the required environment variables, with commands such as `export API_TOKEN="your-token-here"`. The second gives the steps for obtaining tokens: visit the service's token page, create a new API token, copy the token and secret, and set the variables. The third states the permissions the token needs, which in the template are read access, write access and optional delete access.